**Q: If I give Claude access to one of my Claude Code projects from my other projects, that's read-only, right?**

No, it covers more than reading. In Claude Code Projects (public beta), turning on access to a project lets Claude in all your other projects read that project's conversation, threads, files, and instructions. In some cases it can read the project memory too, meaning the notes Claude keeps about the project. Beyond reading, Claude can stop, rename, archive, or restore that project's threads, the parallel sessions that each handle a task.

The grant reaches every other project you have, not just one. This cross-project access is available on Pro, Max, and Ultra plans, and it's off for each project by default.